The postmortem-report skill directs the agent to two existing inputs when it writes a postmortem in the "Ship Your First Managed Agent" workshop. One is the investigators' findings, stored in `/workspace/findings/*.json`, which the agent starts from instead of investigating again; in the workshop's multiagent part, an investigator is assigned to each on-call page. The other is team memory, where any postmortem conventions that the agent finds are to be followed.